Before a pilot goes to real store staff, an operations director, Hye-jin, asks her team two questions: which rules does the connector to our systems actually enforce, and what must we alter before running it in production?

The team built on anthropics/commerce-agents, where the merchant agent on Managed Agents reaches back-office systems through an MCP server that the business hosts. The reference one is `merchant-mcp-server`. Each of Hye-jin's questions has its own document.

What the merchant MCP server enforces is written up in `docs/safety.md`. The change that a production deployment makes is described in the identity section of the merchant MCP server's own README.

The server matters because it stages every change and applies one only when the platform's approval prompt has been answered. The repository also states that business rules, authorization, and compliance are the deployment's, so those remain with her team.